**Q: We added an organization ID to our third-party Claude Desktop deployment late. Can users' earlier sessions be brought over automatically?**

Yes, with a beta setting. Claude Desktop v1.44121.1 (2026-09-02) added `claudeAiImport.automatic3pImport` for third-party (3P) deployments. Two conditions must hold: the setting is `true`, and `deploymentOrganizationUuid` is set.

The app then copies that computer's earlier third-party sessions, the ones stored before an organization ID was configured, into that organization's session store. The copy happens once per device and runs in the background. It works independently of `claudeAiImport.enabled`, so the value of that key doesn't affect it. If a user quits the app partway through, the interrupted copy resumes on the next launch.